Vim visual mode and visual-line mode were added to Claude Code, Anthropic's agentic coding tool for the terminal, in version 2.1.118. Lowercase `v` enters visual mode and uppercase `V` enters visual-line mode. The two modes came with selection, operators, and visual feedback, so text can be selected and then acted on with an operator.